From planning through measurement, Claude Academy's program for life scientists moves in six stages. It opens with "Lay the groundwork" and "Give AI the context and goals it needs," continues with "Build good habits for working with AI" and "Learn to work agentically," and ends with "Find the edge of Claude's evolving capabilities" and "Set benchmarks for the progress that matters to you." Together these sections form AI Fluency for Scientists (beta).